**Q: I'm an engineering manager who skipped Level 1. I assume Anthropic's Claude Code, Level 2 workshop is only for hands-on engineers who finished the first course?**

Neither part of that assumption holds. The workshop is for technical individual contributors and leaders alike, from engineers and data scientists to engineering managers, directors and CTOs. It covers people in engineering, IT and infrastructure, data, AI or product. As for Level 1, you should either have finished Claude Code, Level 1 or already use Claude Code hands-on, so your own experience can stand in for the course. Anthropic also describes the intended attendee as someone who has had early wins with Claude Code and is ready to hand it whole projects.